One form of Claude Code's `Unable to resize image` error asks for a format conversion:

```text
Unable to resize image — image processing is unavailable and dimensions could not be read from the file header. Please convert the image to PNG, JPEG, GIF, or WebP.
```

It means Claude Code could neither process the attached image nor find its dimensions in the file header. Convert the file to one of the four formats listed and attach it again. For PNG, JPEG, GIF and WebP, Claude Code checks the dimensions from the header and does not need to decode the image.